Where does a primitive value end up when the Anthropic Go SDK decodes a response union, the flattened struct that merges the fields of every object variant? It stays in that same struct, beside the object properties. Two marks set such a field apart from its neighbors. An object property has a tag such as `json:"dog_breed"`, whereas a primitive field features the tag `json:"...,inline"`, and its Go name is prefixed with `Of`.